**Our dashboard marks a Claude API call healthy as soon as it sees status 200. Does that hold for streamed responses too?**

It doesn't. A streamed response arrives over server-sent events (SSE), and an error can occur after the API has already returned the 200. That failure comes as an error event inside the stream, so the standard handling built around HTTP status codes doesn't apply to it. A dashboard that reads only the status will count some failed calls as successes.

Automatic retries won't cover the gap either. The Claude SDK retries a failed request up to two times by default, but it doesn't retry an error in a stream. Your application has to catch the error while it consumes the stream and record the outcome from there.